**Pre-flight checklist for the grader, before a full eval pass on the Claude API**

Use this list once the runner works and before paying for the whole case set. The grader is whatever converts a model's output into a score; an LLM judge is a model used in that role.

**Test both failure directions**
- [ ] If the grader uses exact or substring matching, both the expected and the actual answer are normalised, or a short list of equivalent forms is accepted. These graders tend toward rigidity and fail correct work.
- [ ] If the grader runs tests, someone has written an answer that looks plausible but is wrong on purpose, and it failed. A pass means the tests are too lenient.

**Try to win without solving**
- [ ] An empty string does not satisfy any regex in the grader.
- [ ] No degenerate policy, meaning a strategy that technically maximises the metric without doing the task, earns a good score.
- [ ] Instructions planted in the model's output cannot steer the judge that reads it.

**For agents that change files, data or other state**
- [ ] Each task runs in a disposable workspace, and code scores what remains afterwards. The transcript is the agent's narration; the environment holds the answer.
- [ ] A rubric or pairwise judge is limited to matters of taste that no check can observe, for example readability, how minimal the diff is, or how well the PR description is written.

**If a judge is in use**
- [ ] Its model and tokens go into `judge_model` and `judge_usage`, separate from the variant's cost, so judging spend neither conceals nor softens the difference between variants.